Anthropic Human Review is always off under Enterprise Frontier Safeguards (EFS), the beta Zero Data Retention offering for eligible organizations using Claude's most capable models. Monitoring continues, though: automated safety monitoring, run by Anthropic, finds flagged cases known as Safety Cases. Those cases are reviewed by people at your organization. Reviewers at Anthropic do not handle them.